**Q: I removed a folder from `allowedWorkspaceFolders`, and the user's Claude Desktop is online. Their SSH session picks up the new list right away, yes?**

No. A running SSH remote session keeps the old list, even while Claude Desktop is connected. The same goes for changes to the list's read-only entries. The session moves to the new list only when Claude Desktop starts a new engine for it, the engine being the Claude Code process that runs on the SSH host.

If you don't want the old engine to go on working with the old list until Claude Desktop replaces it, you can end that engine yourself.